**Decision guide: which part of Hugging Face Skills fits the task?**

Hugging Face Skills, a plugin in the Claude plugin marketplace, bundles 8 specialized skills. This guide matches common goals to those skills, to the plugin's slash commands and to the key features in its listing.

**You want to fine-tune a large language model.** The model training skill applies, and `/hugging-face-model-trainer` fine-tunes LLMs on cloud GPUs. Among the plugin's listed key features, multi-GPU support, real-time training monitoring, cost estimation tools and automatic model saving to the Hugging Face Hub are relevant to this goal.

**You want to prepare or organize data.** The dataset creation and management skill covers this, and `/hugging-face-datasets` is the command that manages datasets.

**You want to measure a model.** Choose the model evaluation skill. Benchmarks are run with `/hugging-face-evaluation`.

**You want to deploy a model locally.** The plugin lists GGUF conversion for local deployment as a key feature.

**You want a record of your experiments.** One skill handles experiment tracking with Trackio.

**You want to run compute jobs, publish a paper or build a tool.** Three separate skills cover compute job execution, research paper publishing and reusable tool building.

**You want to work with the Hub itself.** The remaining skill performs Hub operations via the HF CLI, a command-line interface. The plugin's core Hugging Face Hub operations through the hf CLI include skill installation, repo management, jobs, datasets, models, Spaces, and discovery.